**How do I archive just one thread of a Managed Agents session on Amazon Bedrock?**

Use the Archive Session Thread endpoint, part of the Claude API's beta Managed Agents endpoints on Amazon Bedrock. It is a POST request whose path names both the session and the thread:

```
POST /anthropic/v1/sessions/{session_id}/threads/{thread_id}/archive
```

A thread here means an execution thread inside a session. The call targets a single thread, the one whose ID you place in `{thread_id}`. Note the `/anthropic/v1/` prefix on the Bedrock path and the `/archive` suffix at the end. A successful call responds with status 200 and the thread object.